"What is sycophancy in AI models?" appears in the "Capabilities and limitations" part of Claude Academy's "How AI works" collection. The entry explains what AI researchers mean when they talk about sycophancy and when it is more likely to show up in conversations. It also gives tactics that people can use to steer AI towards truth.